Developers who write their own `SessionStore` adapter for the Claude Agent SDK for TypeScript can test it with a helper that ships in the SDK, whichever test runner they use. The helper is `runSessionStoreConformance`. Release 0.3.345 introduced it through a new entry point, marked alpha, at `@anthropic-ai/claude-agent-sdk/testing`.

```ts
import { runSessionStoreConformance } from '@anthropic-ai/claude-agent-sdk/testing';
```